Tomás, a bioinformatician with large folders of sequencing results, is reading a rule that stops forced deletes. He wonders what text appears when the rule fires and where in the file that wording lives.

The rule is `block-dangerous-rm`, an example in the hookify plugin of the anthropics/claude-plugins-official repository. Its file opens with YAML frontmatter, the settings between `---` lines, including the pattern `rm\s+-rf`. The markdown body below the frontmatter is the message shown when that pattern matches:

```markdown
⚠️ **Dangerous rm command detected!**

This command could delete important files. Please:
- Verify the path is correct
- Consider using a safer approach
- Make sure you have backups
```

After the heading "Dangerous rm command detected!", the message warns that important files could be deleted. Its three requests are to check the path, think about a safer approach and confirm that backups exist.